**Async tools call for a loop of your own**

Async tools, a feature of the Claude Messages API, allow Claude to carry on with other work during a slow tool's execution. Anthropic's SDK tool runner, which is in beta, has no support for them. Under the runner, every tool call blocks Claude until its result arrives. An application that depends on async tools therefore skips the runner and implements the tool-use loop directly against the Messages API.